The `aws_account_id` argument is required in the Anthropic Terraform provider on two platforms: Claude Platform on AWS (`platform = "aws"`) and Claude Managed Agents on Amazon Bedrock (`platform = "bedrock"`). It works as a guard against acting in the wrong AWS account. Whether the AWS credentials come from the default AWS credential provider chain or from `aws_profile`, the provider stops unless they belong to the account that the argument names.

```hcl
aws_account_id = "123456789012"
```